**The `CanUseTool` type (TypeScript Claude Agent SDK)**

`CanUseTool`, imported from `@anthropic-ai/claude-agent-sdk`, is the type of the callback that receives Claude's approval requests and questions. A function of this type is async, takes `toolName`, `input` and `options`, and is passed to the SDK as `{ canUseTool: handleToolRequest }`. Its third argument includes `{ signal: AbortSignal, suggestions?: PermissionUpdate[] }`: a cancellation signal and optional proposed permission updates that avoid re-prompting.

```typescript
import type { CanUseTool } from "@anthropic-ai/claude-agent-sdk";

const handleToolRequest: CanUseTool = async (toolName, input, options) => {
  // options includes { signal: AbortSignal, suggestions?: PermissionUpdate[] }
  // Prompt the user here, then return allow or deny
  return { behavior: "deny", message: "User declined" };
};

const options = { canUseTool: handleToolRequest };
```